A high school chemistry teacher, Devon, has heard that Claude has a catalog of add-ons, but he can't find the way in. He uses the desktop app at home and a browser at school.

What he wants is Claude's unified directory, the single place for browsing and installing skills, connectors, and plugins. The steps are:

1. Open Claude or Claude Desktop.
2. Click "Customize" or "Plugins" in the left sidebar.
3. Click the tab to view: Skills, Connectors, or Plugins.
4. Open the Discover tab.

On the school computer, Devon has a shortcut for the second step. On the web, he can go directly to the Customize page at claude.ai/customize, then choose one of the three tabs and open Discover.